Rafael's monitoring tool stores one record per Claude API session. When a notification about a thread within a session arrives, it overwrites the session's record, and he cannot tell which thread went quiet or ended.

The Claude API's beta webhooks give threads three event types: `session.thread_created`, `session.thread_idled` and `session.thread_terminated`. Their data carries two relevant IDs. `session_id` identifies the session, and `session_thread_id` is the ID of the session thread that the event refers to. Keying on the pair keeps threads apart while still grouping them under their session. In plain Python:

```python
data = payload["data"]
if data["type"].startswith("session.thread_"):
    key = (data["session_id"], data["session_thread_id"])
    threads[key] = data["type"]
```

The deprecated `id` in `data` would not help: it holds the ID of the resource named by the prefix of `type`, which for these events is `session`.